Getting JFrog to act on a request from Claude Code takes a natural-language message of the usual kind, such as "Show me curation audit events from the last 7 days." Requests that are relevant to JFrog get routed through it for action. Two conditions come first: installation and authentication of the JFrog plugin, the official Claude Code plugin made by JFrog.